**What the directory side of the Compliance API covers**

Within the Claude Compliance API, the directory endpoints return the structure of a Claude Enterprise organization in four parts: its linked organizations, the users in each organization, the roles each one defines, and its groups along with their members. Groups may be role-based access control (RBAC) groups or groups provisioned through SCIM (System for Cross-domain Identity Management). Common uses are seeding eDiscovery user lists, building reporting dashboards, and reconciling group membership against an external system of record.